To find the rules that govern Anthropic's bug bounty, go to https://hackerone.com/anthropic. That address is Anthropic's program page on HackerOne, and Claude Code's security policy names it as the place where the Bug Bounty Program Guidelines are defined. The policy in question is SECURITY.md, kept in the anthropics/claude-code repository on GitHub.